**A retrieved session shows a model ID the agent doesn't use**

If you retrieve a session from a self-hosted Claude Managed Agents server and see a model ID that differs from the agent's model, the most recent reply may have come from a substitute. With the `anthropic` provider, another Claude model can step in after a safety classifier declines a request, and the session then displays that model's ID where the agent's would be. This is model fallback, and there is no event that announces it.